The frontend-design skill in anthropics/claude-plugins-official separates two kinds of motion. Motion that the user did not trigger should be used sparingly and deliberately, only to draw attention. According to the skill, a single orchestrated moment, such as one page-load sequence or one reveal, lands better than scattered effects, while fade-and-slide-up entrances on each section and hover transitions on every card are the generic default and read as AI-generated. Motion that answers a person's action, like opening, expanding or confirming, is welcome when it shows what changed.